The AgentPhone connector, which gives AI agents their own phone line, lists three tools with "webhook" in their names. A webhook here is the user's own endpoint, which AgentPhone allows as a way to drive calls. The three tools in its Claude marketplace listing are:

```
get_webhook
delete_webhook
list_webhook_deliveries
```